**I wrote cleanup code that treats `budget_reached` as a dead session and spins up a fresh one. Is that the right approach?**

There is no need to start over. A Claude Managed Agents (beta) session that reaches its budget is not terminated. It pauses and goes idle with a `stop_reason` of `budget_reached`, and its history and sandbox are preserved just as they are for any other idle session. To continue, update the session to change or remove the budget, and the work that the budget paused resumes. If you change it, the new `max_list_cost` must be strictly greater than the list cost the session has already consumed, or the update is rejected with a 400 error.